Changes to the memories inside a memory store leave the store's last-changed time as it was. That timestamp moves when the store's `name`, `description` or `metadata` is edited, or when the store is archived. The Anthropic Terraform provider reports it in RFC 3339 format through the `anthropic_beta_memory_stores` data source, where each entry in `items` carries it as `updated_at`.

```hcl
data "anthropic_beta_memory_stores" "stores" {}

output "first_updated_at" {
  value = data.anthropic_beta_memory_stores.stores.items[0].updated_at
}
```